**Scope of `SandboxNetworkConfig` in the TypeScript Agent SDK**

`SandboxNetworkConfig` is the network-specific configuration for sandbox mode in the TypeScript Agent SDK, supplied as the `network` field of `SandboxSettings`. Its settings apply to sandboxed Bash commands, and they do so when `enabled` is `true` in the parent `SandboxSettings`. They place no restriction on the WebFetch tool, which uses permission rules instead.

```typescript
options: {
  sandbox: {
    enabled: true,
    network: { deniedDomains: ["example.com"] }
  }
}
```